Diego's research assistant crashed with a missing-key error while saving a conversation. His code read `stdout` from every Python result, and this result had no such field.

What he met is the `encrypted_code_execution_result` object of the Claude Messages API. It holds the output and exit code of Python code that Claude ran with the code execution tool, with standard output in encrypted form, and it is sent back in a later request. The string `encrypted_stdout` takes the place of `stdout`. The remaining fields match the plain result: `stderr`, a numeric `return_code`, and a `content` array of `code_execution_output` items that each carry a `file_id`. Diego should check `type` before reading fields and save `encrypted_stdout` for the later request.

```json
{
  "type": "encrypted_code_execution_result",
  "encrypted_stdout": "<encrypted string>",
  "stderr": "",
  "return_code": 0,
  "content": []
}
```